Before launching a live sports-commentary agent, a producer must choose its model. One requirement is firm: when a match is delayed by rain, the app has to give the agent new operator-level context without ending the session.

In Claude Managed Agents (beta), that is done with a `system.message` event, which appends system-level context for the current turn and later ones. Support depends on the model. The event works on:

- Claude Fable 5.2, Claude Fable 5.1 and Claude Fable 5
- Claude Mythos 5.2, Claude Mythos 5.1 and Claude Mythos 5
- Claude Opus 4.8 and later
- Claude Sonnet 5.5 and later
- Claude Haiku 5.5

Claude Sonnet 5 is excluded, so a producer who prefers the Sonnet line needs Claude Sonnet 5.5 or later. The check looks only at the agent's primary model, which makes that setting the one to compare against the list.